# Questions and answers: when to resend after a failure creating an Amazon Bedrock session

These answers apply to Claude Managed Agents on Amazon Bedrock and its beta endpoint `POST /anthropic/v1/sessions`. `initial_events` holds the user messages sent at creation, and the sandbox is where built-in tools run.

**My session mounts an S3 folder and the sandbox never came up. Should I send my first messages again?**
No. When a session has an `s3_mount` or `s3_object` resource, the messages it accepted in `initial_events` are kept even though the sandbox did not start.

**Why did the create call succeed at all?**
For such a session, a request with `initial_events` attempts the sandbox start and does not wait for the result. The session exists regardless of the outcome.

**Where do I learn what went wrong?**
Read the session's `session.error` events. They cover a mount or copy that failed and a `working_directory` that could not be created, and they may describe other causes as well.

**Is it the same without S3?**
It differs. If the session has neither an S3 resource nor an S3 skills folder, a request with `initial_events` can wait for the sandbox and fail when it does not start.

**I got a 400 error naming `budget`. Will a retry work?**
Not when the cause is that the service does not support the field. In that case no session was created and an identical request fails again. Dropping `budget`, the session's enforced spend ceiling, leaves the new session with no limit on spend, so resend without it only when you accept that.